**"Cowork requires the `vhost_vsock` kernel module" in Claude Desktop on Linux (beta)**

"Cowork requires the `vhost_vsock` kernel module" is one of the requirement messages that Cowork, the feature for longer agentic work, can show in the Claude desktop app on Linux (beta). To clear it, load the module and then restart the app:

```bash
sudo modprobe vhost_vsock
```

The effect of `modprobe` lasts for the current boot only. Having the module loaded after later reboots takes a separate step, which is writing its name to `/etc/modules-load.d/vhost_vsock.conf`:

```bash
echo vhost_vsock | sudo tee /etc/modules-load.d/vhost_vsock.conf
```